A developer at a bicycle retailer sees that the warranty specialist in his support system scores just as well now that the main agent calls it as a tool. He is eager to clear out the old code but worries about removing something that is still in use.

In Anthropic's single-agent-loop-kit, step 4 of the skill ("Keep a subagent, called as a tool") calls this outcome "holds". The recommendation is to keep the new variant. Cleanup waits until the person agrees, and its scope is narrow: delete what only the old handoff used, the handoff being the earlier route in which the main agent passed the conversation to the subagent. Anything the new tool still runs on stays, and so does anything another subagent still runs on. The subagent itself keeps its own context and continues to run behind the tool.